Trying to get a stuck conversation moving again, the developer of a vegetable-garden planner on `claude-opus-5-6` adds a setting that tells the Claude API to drop stale reasoning. The original error disappears, and a new one takes its place, ending:

```text
block_binding: Extra inputs are not permitted
```

The `block_binding` object belongs to preserved thinking and holds `prefix_mismatch_behavior`, which controls what happens to a thinking block whose preceding content changed. This error has two possible causes.

First, the `thinking-binding-controls-2026-08-01` beta header didn't reach the API; a proxy or library might have removed it. Second, thinking is off. `"drop_block"` needs `type` set to `"adaptive"`:

```json
{
  "thinking": {
    "type": "adaptive",
    "block_binding": {
      "prefix_mismatch_behavior": "drop_block"
    }
  }
}
```

If the requests turn thinking off, remove the invalid thinking from the history by hand instead.